Logging a clinic deadline takes seven pieces of information: the case (a slug or client-last-name keyword), the type of deadline, a one-line description, the due date, the triggering event with its statute or rule cite, the student who owns it, and a warnings list. They are laid out in a fenced block for the student to copy:

```
/legal-clinic:deadlines --add
  case=[case slug or client-last-name-keyword]
  type=[response|hearing|statute-of-limitations|discovery|cure-period|filing-window|notice|other]
  description="[one-line description of what is due]"
  due=[VERIFY — student + supervisor compute from triggering event]
  source="[triggering event + statute/rule cite, e.g., 'UD complaint served 2026-05-04, CCP § 1167']"
  owner=[student name]
  warnings=[14,7,3,1]
```

Filling those fields from the intake is the job of `/legal-clinic:client-intake`, a skill in Anthropic's claude-for-legal legal-clinic plugin.